**Our assistant switches roles partway through a chat, from sales questions to support, and each role has different instructions and tools. How much control do we get on Anthropic-managed Claude on Google Cloud?**

Claude Models on Google Cloud (Anthropic managed) supports mid-conversation system messages, which carry no beta label. Two related features are in beta: mid-conversation tool changes and turn-scoped system messages.

For control over tool calls, you have forced tool use, parallel tool use and programmatic tool calling. For output shape, there are structured outputs, including strict tool use. Message streaming is supported along with fine-grained tool streaming. None of those call, output or streaming features is marked beta. Model support is a separate question, answered under **Availability** on each feature's documentation page.